**Planning your own trial of an elapsed-time clock**

Before adopting time awareness for an agent on the Claude API, measure it on your own workload. The technique pairs a sentence saying that time matters with a clock such as `[elapsed 252s]` appended before each request. Anthropic's runs with Claude Opus 5.5 at `medium` effort on Humanity's Last Exam (HLE), a set of expert-written questions with exact answers, suggest four rules for the trial.

1. **Report the median and the mean.** For the single agent, the typical HLE question (the median of per-question ratios) took 14% less time at 9% lower cost. Averages fell much further, 43% for time and 37% for cost, since the changes shortened a few very long questions.

2. **Grade more than once.** Claude Opus 5 as judge put the score 0.9 points lower, with a 95% interval from 2.5 lower to 0.7 higher, which is no clear change. Claude Opus 4.6 as a second grader put it 1.9 points lower (95% interval 0.2 to 3.7 lower).

3. **Test each architecture separately.** A team configuration, in which a lead agent can start same-model helpers, saw its typical HLE question time change by 3% or less, and its score didn't change clearly.

4. **Time it with your own tools.** Anthropic states time as a ratio between configurations and gives no minutes, because its harness's search, fetch and sandbox tools set part of the duration and yours will differ. Its runs also passed tool use through an internal safety check that customer requests don't have. That check added time to every request and probably makes the savings on DRACO, the deep-research benchmark, look slightly larger.